**Q: I entered the wrong price on a reevaluation in TRES Finance. Can I send just the new price and the ID?**

No, all five arguments are required. The `updateReevaluation` mutation, which the tres-cost-basis skill in the TRES Finance plugin for Claude Code uses to change an existing reevaluation (a fair market value adjustment to inventory lots), needs `reevaluationId`, `unitPrice` as a Decimal, `timestamp` as a DateTime, `assetClassId` and `currency`. It returns a `status`.

```graphql
mutation UpdateReevaluation(
  $reevaluationId: Int!,
  $unitPrice: Decimal!,
  $timestamp: DateTime!,
  $assetClassId: Int!,
  $currency: Currency!
) {
  updateReevaluation(
    reevaluationId: $reevaluationId,
    unitPrice: $unitPrice,
    timestamp: $timestamp,
    assetClassId: $assetClassId,
    currency: $currency
  ) {
    status
  }
}
```